Partway through a long refactor, Yuki noticed that Claude had attempted an action in her main project folder, been stopped, and then carried on. She wanted to understand what Claude had been told at that moment.

Her Claude Code session was isolated in a git worktree, a separate working directory with its own branch, because she had launched it with `--worktree` and not `--tmux`. When the isolation checks block a tool call, such as an `Edit` aimed at the main checkout or a Bash command whose working directory resolves there, Claude receives the refusal as a tool error. That error names the worktree the session is isolated in and says how to proceed. Claude therefore learns both where it is allowed to work and what to do next, rather than seeing an unexplained failure.